**`localhost` and five refused endings**

`localhost` cannot appear in `allowed_domains` or `blocked_domains` for the `web_search` and `web_fetch` tools in Claude Managed Agents (beta header `managed-agents-2026-04-01`). The API also rejects any host that has one of these endings:

- `.localhost`
- `.local`
- `.internal`
- `.localdomain`
- `.invalid`

A name such as `api.internal` therefore fails even though its characters are all permitted.